Which Claude Tag resource in Terraform causes an irreversible loss when it's destroyed? A destroyed workspace resource leaves the workspace's settings in place, and a destroyed Bundle target detaches a Bundle. The channel is different: its destruction takes the Slack channel out of Claude Tag together with its sessions and memory, permanently. The resource type to treat with care is therefore `anthropic_beta_claude_tag_slack_channel`. Claude Tag's API is beta and restricted to Claude Enterprise organizations.